**I'm new to email marketing and want to send only to certain groups of contacts in Poptin, say people who bought something. Can the Email Campaigns - Automations.app plugin help with that?**

Yes. In Poptin such a group of contacts is called a segment, and the plugin's `build-poptin-email-segment` skill creates or updates reusable segments. It builds them from four kinds of data: verified contact properties, tags, purchase behavior, or campaign engagement. Your buyers would be a segment based on purchase behavior. Because the skill updates segments as well as creating them, you can revise one you already have. Email Campaigns - Automations.app is listed on the Claude marketplace and is instruction-only, so you connect Poptin separately.